**Eighteen, seventeen, fourteen: counting the models behind Claude data residency**

Data residency on Claude Platform covers two controls: inference geo, which decides where a model runs and is set with `inference_geo`, and workspace geo, which decides where data is stored at rest. The feature has the status Available on three platforms, but only for select models. The three model lists nest inside one another, so they are easiest to learn by subtraction.

The longest list belongs to the first-party Claude API. It has 18 models, and the same 18 apply whether the call goes through the Messages API or through Claude Managed Agents.

Remove Claude Mythos Preview and 17 remain. That is the list for Claude Models on Google Cloud (Anthropic managed), where data residency is offered through the Messages API alone. Claude Mythos Preview therefore appears on the Claude API list and on neither cloud list.

Remove Claude Mythos 5.2, Claude Mythos 5.1 and Claude Mythos 5 as well, and 14 remain. That is the list for Claude Platform on AWS, which covers both the Messages API and Managed Agents and names no Mythos model.

Because the AWS list is the smallest, it is also the set common to all three platforms:

| Family | Versions supported everywhere |
| --- | --- |
| Claude Fable | 5.2, 5.1, 5 |
| Claude Opus | 5.6, 5.5, 5, 4.8, 4.7, 4.6 |
| Claude Sonnet | 5.6, 5.5, 5, 4.6 |
| Claude Haiku | 5.5 |

A listed model does not imply identical settings everywhere. Workspace geo cannot be configured on either cloud platform, and the Anthropic-managed Google Cloud platform also leaves the workspace's inference geo settings fixed.